`high` is the effort level to use as a default for most tasks on Claude Fable 5. Effort is the primary control for weighing intelligence against latency and cost on this model. From that starting point, move up to `xhigh` for the most capability-sensitive workloads, and move down to `medium` or `low` when the work is routine.